**What is the `/cwc-fix` command in the Agent Battle workshop for?**

It is a troubleshooting command for when the workshop stack breaks mid-session. Agent Battle is Anthropic's workshop demo on Claude Managed Agents, in which a cloud-run agent drives a local Minecraft bot over MCP. The command is defined in `agent-battle/.claude/commands/cwc-fix.md` in the GitHub repository anthropics/cwc-workshops, and its description reads "Figure out why the Agent Battle stack isn't working and fix it". It instructs Claude to diagnose and repair the infrastructure while leaving the participant's `AGENT` config alone.